A wedding planner keeps a notes file of decisions she talked through with Claude so she can paste them into new conversations. In Claude Duet, Anthropic's research preview that you message like a person (by waitlist on Pro, Max, and Ultra plans in five countries), she can retire much of that file. Claude Duet searches past chats to recover context from earlier work, which saves her from explaining the venue shortlist again.

The search has boundaries. It covers her Claude Duet chats and her chats in Claude that sit outside of projects, so a conversation held inside a project falls beyond its reach. Deleting a chat also removes it from search, so a discussion she deleted last month won't turn up.